To point the Messages API at a tunneled Model Context Protocol (MCP) server, pass the server's hostname through the MCP connector. To give an agent the same server, attach that hostname to the agent in the Claude Console. In both cases the hostname looks like `docs.<your-tunnel-domain>`, because MCP tunnels on Claude Platform, in research preview, address every exposed server by a name under your tunnel domain.